Installers at a rooftop-solar company wait on county permits, and someone in the office checks each county's website by hand every morning. The same person then retypes approved jobs into an old desktop scheduling program. Neither system offers an API, so the company's one developer has nothing to call.

The browser and computer toolsets in Anthropic's Python and TypeScript SDKs fit this gap. They let a developer build an agent that works in a web browser or on a desktop, and that agent can use applications with no programmatic interface. The browser toolset covers the county websites, and the computer toolset covers the scheduling program.

Both toolsets are in beta. The developer supplies a driver, the component that operates the browser or desktop, and the SDK connects Claude to it. Starting from a provider's driver keeps the agent to a few lines of code.